An expired Developer API key no longer authenticates to the Claude API: requests that use it get back a 401 `authentication_error`. Expiry is final. The only action available on the old key is deleting it, as it can't be switched back on. Access returns once you create a new key and send requests with that one.